A finance director needs the board to authorize new bank arrangements and assumes he must wait for the directors to convene. He asks the in-house legal team whether there is another way.

According to the written-consent skill in the corporate-legal plugin of Anthropic's anthropics/claude-for-legal repository, most routine board approvals do not need a meeting. The skill names five kinds that happen by unanimous written consent: officer appointments, equity grants, bank authorizations, contract approvals above the officer threshold, and intercompany arrangements.

His request falls in that list. The skill's stated purpose is to draft such consents quickly in the company's house format, find the prior consent closest to what is needed, and flag actions where outside counsel should look before anyone signs. The resulting document is a draft for attorney review.